Account information, transaction details and payment processing are the three areas of PayPal that an AI assistant is said to be able to access and manage programmatically, with other PayPal financial services mentioned only as a potential addition. That claim comes from the Claude marketplace listing for the PayPal MCP server, the connector that links AI agents to PayPal over MCP (Model Context Protocol).